Having zero connected tools does not prevent a small business owner from getting a recurring report on schedule. Claude is instructed to make a single request for a CSV export, produce the very same report from the uploaded file, and hold to the agreed cadence. This fallback for owners without connectors appears in `report-pack`, one of the skills in Anthropic's Small Business plugin.